**Writing a runbook for SPIRE key rotation with an inline JWKS on Anthropic. What order do the steps go in, and how often will this come up?**

Each rotation has two steps when your Anthropic federation issuer holds an inline JWKS, meaning signing keys registered directly instead of found through a discovery URL.

1. Add the new key before workloads start presenting it.
2. Remove the superseded key once the tokens that it signed have expired.

Don't treat the second step as optional cleanup. A stale key left in the inline JWKS remains trusted indefinitely.

Plan for frequent runs. By default, SPIRE rotates its JWT signing keys on the same schedule as its CA, which is the `ca_ttl` setting, 24 hours.